Before pitching a chat-ops bot that posts Claude admin events to a team channel, a freelancer needs real event data to parse. She has no Claude Enterprise contract and has been faking payloads by hand.

Her bot only needs the Activity Feed of the Compliance API, the record of who did what and when, and testing the feed alone does not require a Claude Enterprise organization. An organization admin can enable the Compliance API on an eligible standalone Claude Console test organization and query the feed with a new Admin API key. The order matters, because the key carries `read:compliance_activities` only if it is created while the Compliance API is enabled.

Eligibility shows on the Compliance page at `platform.claude.com/data-controls/compliance`. A page-not-found error, or a page without the **Compliance API** section, means the organization is not eligible for self-service enablement. Recording is not retroactive, so she generates test events after enabling.